**Recipe: a `check_links` custom tool for a Claude Managed Agents session in TypeScript**

Imagine an agent that declares a custom tool named `check_links`. The client could write the full streaming loop and execute each call itself. This recipe takes the other option and uses the session tool runner from the SDK's beta namespace, which runs allowed calls, sends their results and reconnects. Confirmations and the agent's messages stay with the client's own loop.

**Step 1: describe the tool.** `betaZodTool` needs a `name`, a `description`, a Zod `inputSchema` and an async `run`. The helper `findBrokenLinks` is application code that resolves to a string.

```typescript
import { betaZodTool } from "@anthropic-ai/sdk/helpers/beta/zod";
import { z } from "zod/v4";

const checkLinks = betaZodTool({
  name: "check_links",
  description: "Check the site's links",
  inputSchema: z.object({ page_path: z.string() }),
  run: async () => findBrokenLinks(),
});
```

**Step 2: write `followSession`.** It begins by opening the stream and only then sends the message, because earlier events are not delivered:

```typescript
const stream = await client.beta.sessions.events.stream(session.id);
await client.beta.sessions.events.send(session.id, {
  events: [{ type: "user.message", content: [{ type: "text", text: "Check the docs site" }] }],
});
```

The same `send` method later carries any `user.tool_confirmation`, including those for `agent.custom_tool_use` events marked `"ask"`.

**Step 3: run both tasks together.**

```typescript
const runner = client.beta.sessions.events.toolRunner(session.id, { tools: [checkLinks], maxIdleMs: 0 });
async function runTools() {
  for await (const call of runner) if (call.isError) console.error(`${call.name} failed`);
}
const stop = new AbortController();
try {
  await Promise.all([runTools(), followSession(stop.signal).finally(() => runner.abort())]);
} finally {
  stop.abort();
}
```

The runner is aborted the moment `followSession` returns. A dropped stream must therefore lead `followSession` to reconnect, and it should return only after reading the status that ends the turn. Use the latest SDK, as an older runner can run a denied call.